A 3D-printing shop has its agent queue jobs, and an operator clicks yes before filament is spent. The first Rust draft starts the printer the instant the click lands. With Claude Managed Agents (beta), that is too early.

For an `AgentCustomToolUse` event (a call to a tool that the client runs) with `evaluated_permission` of `Ask`, the client sends `user_tool_confirmation`, stores the allowed call by ID, and waits. It runs the tool once the server echoes a `UserToolConfirmation` event with the same `tool_use_id` and a `result` of `Allow`. In this Rust SDK code, `approve` asks the operator, `confirm` sends the confirmation, and `run` executes the tool and sends its result:

```rust
let mut approved = std::collections::HashMap::new();

// for an AgentCustomToolUse call; Permission = BetaManagedAgentsAgentEvaluatedPermission
Some(Permission::Ask) => {
    let allowed = approve(&call.name, &call.input);
    confirm(&call.id, allowed).await?;
    if allowed {
        approved.insert(call.id.clone(), call);
    }
}

// Event = BetaManagedAgentsStreamSessionEvents
// Decision = BetaManagedAgentsUserToolConfirmationResult
Event::UserToolConfirmation(echo) => {
    if let (Some(call), Decision::Allow) = (approved.remove(&echo.tool_use_id), echo.result) {
        run(&call.id, &call.name, &call.input).await?;
    }
}
```